**What does the outermost JSON look like when I call the Claude Code usage report endpoint? Is it just a list?**

It is an object, and the list sits inside it. A successful (200) response from Get Claude Code Usage Report (`GET /v1/organizations/usage_report/claude_code`, a beta organization endpoint in the Claude API) has three top-level fields:

- `data`: the array of Claude Code usage records for the requested date.
- `has_more`: a boolean that is true when more records exist beyond the current page.
- `next_page`: an opaque cursor string for fetching the following page, or `null` when no pages remain.

Your parser should read `data` for the metrics and look at `has_more` and `next_page` to decide whether another request is needed. The type of this response object is `BetaClaudeCodeUsageReport`.